**Finding the versions of an agent on Amazon Bedrock**

To see which versions a particular agent has, a developer working from the Amazon Bedrock version of Anthropic's beta API reference sends a GET request that carries the agent's identifier in the path. That identifier fills the `{agent_id}` placeholder, which sits between `/anthropic/v1/agents/` and `/versions`:

```
GET /anthropic/v1/agents/{agent_id}/versions
```

The reference names this operation List Agent Versions and documents it under the heading "Versions (Amazon Bedrock)".